**Our agent forces a tool on every call. Does that clash with compaction?**

*We set `tool_choice` to type `any`, plus `stop_sequences`, and we track a task budget.*

All three clash, with different reach. The Claude API rejects an on-demand compaction request (beta `compact-2026-09-04`) that carries `stop_sequences`, `output_config.format`, or a `tool_choice` of type `any` or `tool`. Those three need to be left out of the compaction request itself. The field `output_config.task_budget.remaining` is stricter: it returns a 400 on the compaction request and also on every request that carries the `compaction` block. Since the block stays first on all later requests, you stop sending that field for the conversation once the block is adopted.